**What GitHub token permissions does a Claude Managed Agents agent need? I was going to reuse my personal token that can do everything.**

Avoid that token, since it has broad access to your GitHub account. For Claude Managed Agents (beta), use a fine-grained personal access token limited to the minimum permissions the job needs. The required scope depends on the action:

| What the agent does | Scope |
| --- | --- |
| Clones a private repository | `repo` |
| Creates pull requests | `repo` |
| Reads issues | `repo` (private) or `public_repo` |
| Creates issues | `repo` (private) or `public_repo` |

Issue work on a public repository can get by with `public_repo`, whereas opening pull requests calls for `repo`.